All of a stack's files, not just the extra ones, have to be listed when self-hosted Claude Managed Agents runs from more than the standard Docker Compose setup. That includes `docker-compose.yml` and, where you have one, `docker-compose.override.yml`. The list goes into the `COMPOSE_FILE` variable in the terminal that you use for Compose commands. A stack that adds `docker-compose.egress.yml` and has no override file would use:

```bash
export COMPOSE_FILE=docker-compose.yml:docker-compose.egress.yml
```